**Q: A code reviewer flagged `"workspace_id": "default"` in my Claude API federation request. It works fine, so why change it?**

The literal `default` is accepted for your organization's Default Workspace, but it is deprecated. Your reviewer is pointing you to the supported form: that workspace's own tagged ID.

```json
{ "workspace_id": "wrkspc_..." }
```

The deprecation covers both places where Workload Identity Federation (WIF) takes a workspace, namely the `workspace_id` field sent to `POST /v1/oauth/token` and the `ANTHROPIC_WORKSPACE_ID` variable read by the Anthropic SDK.

Removing the field is a different thing from naming the Default Workspace. Without `workspace_id`, the server scopes the token to the federation rule's sole enabled workspace, whichever that is. A rule enabled for all workspaces or for more than one requires the field.